New hires on a mobile team say the coding assistant's shared team notes differ from what their mentor described, and the welcome guide seems to have vanished. The team lead wants a record of recent changes.

The Compliance API logs team-level Claude Code changes in its activity feed, `GET /v1/compliance/activities`. The relevant `activity_types[]` values are:

- `claude_code_team_memory_updated`: team memory shared with the organization was updated.
- `claude_code_team_memory_acl_updated`: an RBAC group was added to or removed from the team-memory ACL, its access list.
- `claude_code_team_onboarding_guide_updated`: a team onboarding guide was created, updated or deleted.
- `claude_code_usage_data_deleted`: all of the organization's Claude Code usage data was deleted from its usage analytics.

```http
GET /v1/compliance/activities?activity_types[]=claude_code_team_memory_updated&activity_types[]=claude_code_team_onboarding_guide_updated
```

A deleted guide shows up under the `updated` type, which covers creation and deletion as well.